Never having written a line of code, a sales coordinator worries that linking Claude to his work tools is out of reach. Anthropic's October 31, 2025 article on the Model Context Protocol (MCP) says coding isn't needed to use Claude Connectors, the pre-built MCP integrations: he browses, installs and authenticates. Anthropic adds that the growing connector library covers most mainstream tools. Coding matters only when no MCP server exists for an application. An MCP server is the piece that exposes an application's tools and data to AI, and building a custom one requires TypeScript or Python knowledge. Anthropic says creating one takes some work but isn't too complex for someone who knows either language, so a gap in the library would be a job for a colleague who does.